**Cleaning up after a failed upload from Claude**

When a file upload to an MCP connector fails, the server never receives Claude's second tool call, which leaves staged bytes for it to delete after the upload's `requestState` string has expired. An upload fails whenever the target answers with a status outside `2xx`. Success should be signaled only once the complete file is in storage, in an uncompressed response whose body Claude disregards. These rules are from the experimental MCP extension `io.modelcontextprotocol/files`.